**Annotated Quotations: Richard Tasker on Spoken Knowledge at Otter**

Richard Tasker is Director of Product Management at Otter, an AI Meeting Assistant that uses Claude. Three of his statements in Anthropic's case study concern where meeting knowledge goes.

**"Our institutional knowledge, our spoken knowledge, is inside of Otter."**
Institutional knowledge is what an organization collectively knows. The case study describes Otter as the living knowledge hub for all of an organization's meetings: it captures critical context across teams continuously and actively syncs real-time conversation insights to key business systems.

**"That's a huge time saver and also just the value of having your Salesforce or Hubspot CRM up to date with what's going on in the deal."**
Here Tasker is speaking of sales teams, and of one concrete case of that syncing. Otter analyzes sales calls automatically, following established methodologies, and sends the insights directly to CRMs (customer relationship management systems) such as Salesforce and HubSpot. The case study says this keeps revenue teams aligned with no manual documentation required.

**"When my avatar joins a meeting, it will know everything I know: every conversation, document, Slack message, and email."**
The third statement is in the future tense and expresses Otter's vision for AI meeting agents. As Otter envisions them, these avatars will be able to represent users in some meetings, leaving humans to focus on higher-value work.